An audit, a migration, a deep research task, and a cross-checking job are all examples of work suited to the same multiagent approach. The signs to look for are many pieces, parts that can proceed in parallel, or a long duration that you want shortened. In Claude Managed Agents (beta), most work requiring several agents fits dynamic workflows, where the agent writes a program that the server runs in the background.